**Claude Desktop: platforms, download and updates**

Claude Desktop is available for three operating systems: macOS, Windows and Linux. It is downloaded from claude.ai/download. Having it installed is a prerequisite for connecting local Model Context Protocol (MCP) servers, such as the Filesystem Server, to the app. A user who already has Claude Desktop installed verifies that it is the latest version by clicking the Claude menu and selecting "Check for Updates...".